A newly appointed Maintainer of a Model Context Protocol (MCP) SDK has been forwarding every small call, such as how to organize a test folder, to the project's senior people. Replies are slow and her pull request queue keeps growing.

SEP-2148, the MCP Contributor Ladder (a Specification Enhancement Proposal created 2026-01-15, Final status), makes delegation the default. Decisions belong at the lowest appropriate level, which keeps the project moving quickly and preserves Core Maintainer bandwidth for cross-cutting concerns. When she is in doubt, she should make the decision at her own level and document it. Escalation is meant for three cases only: she is blocked, the decision has project-wide implications, or process explicitly requires it. The test folder meets none of these, so she can choose a layout, write down the reasoning, and continue.